The listener-creator skill lives at `email-agent/agent/.claude/skills/listener-creator/SKILL.md` in Anthropic's claude-agent-sdk-demos repository on GitHub. It creates event-driven email listeners, which are TypeScript files that monitor email events and run custom logic when their conditions are met. The skill is part of the Email Agent Demo, a demonstration email client. Anthropic states that the demo is intended for local development only and should not be deployed to production or used at scale.